**Q: How does Claude Code let one Rakuten engineer get more done? Concrete example?**

The example from Rakuten is delegation of parallel tasks. Yusuke Kaji, Rakuten's General Manager of AI for Business, put it this way in Anthropic's customer case study: "You can have five tasks running in parallel by delegating four to Claude Code while focusing on the remaining one."

In Kaji's picture, the engineer keeps one task for personal attention while Claude Code carries the other four at the same time. The case study links this to Claude Code's autonomy, which it says has started to multiply engineering capacity across Rakuten.